**`ClaudeAgentOptions` (Claude Agent SDK for Python)**

`ClaudeAgentOptions` is the object that carries settings in the Claude Agent SDK for Python. It is built with keyword arguments such as `system_prompt` and `max_turns`, then handed to `query()`, the async function for querying Claude Code, through the `options` parameter.

```python
from claude_agent_sdk import query, ClaudeAgentOptions

options = ClaudeAgentOptions(
    system_prompt="You are a helpful assistant",
    max_turns=1
)

async for message in query(prompt="Tell me a joke", options=options):
    print(message)
```